**After a credential is deleted, can its secret still be sent?**

*Q: We deleted a Claude Code agent proxy credential. Is the secret really gone, and how do I tie the audit event back to its profile now?*

The `ccr_agent_proxy_credential_deleted` activity in the Compliance API feed (`GET /v1/compliance/activities`) means the credential's secret material was removed and can no longer be sent to any host.

For the link back, the event carries `credential_id`, the deleted credential (e.g. "apc_01HX..."), and `profile_id`, the agent proxy profile it belonged to (e.g. "capp_01HX..."). The profile ID is included so you can correlate the deletion with that profile's other audit events after the credential row no longer exists.